For impactful presentations that call for a dramatic, cosmic look, Anthropic's theme-factory skill offers a theme built on deep purples and mystical tones. Its name is Midnight Galaxy. The definition lives in the anthropics/skills repository on GitHub, Anthropic's collection of skills for Claude, at the path `skills/theme-factory/themes/midnight-galaxy.md`.